**Flagging an outdated article without having the flag cited**

A help article that hasn't been updated in 12 months may be wrong, and a support bot on the Claude API should be able to tell users so. The caution shouldn't show up as a cited source, though. The Claude Cookbook's citations notebook, which runs `claude-sonnet-5-5`, handles this for PetWorld's loyalty program article by attaching a warning that says the content may be out of date. That warning can shape Claude's answer while staying out of the citations, because it is placed in the document block's `context` field.